The static-types exception is one of three departures from SemVer (semantic versioning) in the Anthropic TypeScript SDK. The `@anthropic-ai/sdk` package generally follows SemVer conventions, but a backward-incompatible change that affects only static types, without breaking runtime behavior, may ship in a minor version. The exception covers type-only changes, such as those to the TypeScript definitions that the library includes for Claude API request parameters and response fields.